Before clearing out a customer-held Amazon S3 bucket used for Enterprise Frontier Safeguards (EFS), one bucket policy statement must go. As long as it remains, no principal can permanently delete an object version under `slab/*` or `safeguards-data/slab/*`, because the deny applies to principal `*` for `s3:DeleteObjectVersion`. Two things fall outside it: versions under `media/`, which it does not name, and lifecycle expiry, which still removes `slab/` versions on schedule. The statement to take out first has the Sid `NobodyHardDeletesSlabVersions`.